**Q: I'm new to this. The Claude app is in our Slack, but when I mention it or DM it, it says "This workspace isn't set up for Claude Tag yet." It's installed, so what's left to set up?**

Pairing is what's left. That reply means your Slack workspace hasn't been linked to a Claude organization on a Team or Enterprise plan, and Claude Tag needs that link. To create it, run the pairing flow, in which a Slack workspace admin sends `@Claude connect` in Slack. You'll know it worked when a mention in the workspace gets a reply. On Slack Enterprise Grid, DMs are a special case: they follow each user's home workspace, so they may need the whole Grid paired.